**The `verify` role can delete object versions. Does that include my actual data?**

Its delete permission covers test objects only. In an Amazon S3 bucket used for Enterprise Frontier Safeguards (EFS, in beta) customer-owned storage, test objects go under `verify/`. The `verify` IAM role writes, reads and deletes them and their versions there, and lists object versions in that prefix. The same permissions apply under `safeguards-data/verify/`.

Outside the test area, the role only reads and lists. It reads the bucket's configuration, lists `inventory/`, and can read the inventory report manifests stored there. On the bucket's KMS key, it has `kms:GenerateDataKey`, `kms:Decrypt` and `kms:DescribeKey`.